Is a cloud account linked if the Verification Portal for Claude Platform shows something other than Linked? It depends on which status appears. An account whose link is complete, but which is still receiving your existing user profiles or has stalled while receiving them, displays **In progress** or **Taking longer than expected**. An account with no link yet displays **Waiting for verification** or **Verification failed**.